**If I save a Datadog key in Claude Tag, does it go live right away or do I turn it on per channel afterwards?**

That depends on whether Datadog is already on the **Claude's connectors** tab. If this is the first credential for the service and you add it from that tab, it is on in every Slack workspace and channel the moment you save it, with no separate step to switch it on. If the service is already on the tab, or for a custom connector if its host is already there, the new credential behaves the opposite way: it starts off everywhere and waits until you choose where it applies.